**We requote the same parts a lot. What does the Claude for Manufacturing plugin save about each operation once a quote is built, and why bother?**

Its quote-build skill keeps an operation record with the quote, for two reasons: revisions re-derive from it, and someone will eventually ask how good the estimates were. For each operation the record holds the part, the revision priced to, `op_seq`, work center, machine class, rung on the hours ladder, path and cutting data basis. It also holds setup and run (low, expected and high, with units), the quantity breaks they were priced at, every source cited, the geometry estimate's `document_ref` and approval state, and the date derived.